**We have several GitHub organizations connected, and someone switched the Claude Approvals policy for one of them. Which Compliance API activity shows that?**

That change is recorded as `claude_code_approvals_org_policy_updated` in the Claude Compliance API activity feed (`GET /v1/compliance/activities`). It appears when an admin changes the organization policy setting of Claude Approvals for a single GitHub organization, meaning either whether its policy applies or which repository holds the policy. The boolean `enabled` reports whether the policy applies after the update. `github_account_id` is the numeric GitHub ID of the GitHub organization the policy applies to, which tells you which of your organizations was touched. Turning Claude Approvals on or off for the whole Claude organization is a separate activity, `claude_code_approvals_org_settings_updated`.